**Q: In what order should a Flutter app set things up when it uses Zoom's Video SDK? I'm never sure whether listeners go before or after the join.**

Listeners come first, before the join. The Video SDK Flutter 5-Minute Preflight Runbook in the partner-built Zoom plugin (anthropics/knowledge-work-plugins) gives this lifecycle order:

1. Initialize the SDK client/context and register event listeners.
2. Generate or fetch the session token from the backend.
3. Join the session and establish media streams.
4. Handle participant, media and control events during the active session.

Registering listeners is therefore part of initialization, ahead of both the token fetch and the join. The runbook's decision tree also names a listener binding or order issue as one possible cause when media state gets stuck.